Day to day, an MCP tunnel stack in Claude Enterprise that Argo CD deploys with your own certificate authority (CA) should sync without running its setup component. The component runs at the first sync, and afterward only for four reasons: the tunnel ID or domain is new, the cluster is new, the CA is new, or the Secret that the component made is gone. Each reason calls for one full sync with setup switched on, after which you switch it off again. The switch is `setup.skip` in your chart values: `false` for that one sync, and otherwise `true`, first applied by a sync that follows the initial one.